**Q: Doesn't `user.interrupt` clear pending tool calls? I assumed I could just drop them from my queue. (Claude Managed Agents, workflow run in progress.)**

Don't drop them. In Managed Agents (beta), a tool call from one of the run's threads might still be waiting on your client after the interrupt, and each such call needs an answer. How you cancel depends on the kind of call:

- **A call that asks for confirmation:** deny it.
- **An allowed custom tool call:** send a result with `is_error` set to `true` and a text in `content` that says why, for example "Cancelled: the operator interrupted the session."

Handle these first, since a `user.message` returns 400 while the session is `idle` with `requires_action`. With async tools, that message is usually accepted.